**Q: I'm hand-writing test fixtures for Claude file objects. For a file that never expires, should my mock leave `expires_at` out or include it?**

That depends on which style of Files API request you're imitating. Current TypeScript code calls `client.files` with no beta header (`@anthropic-ai/sdk` 0.119.0 or later), and there `expires_at` is `null` when the file has no expiry. Your fixture should include the field with a `null` value.

Requests that still send the old `files-api-2025-04-14` header behave differently: they get `expires_at` back only when an expiry is set. A fixture copied from such a response would lack the field for a non-expiring file and wouldn't match what the header-free API returns. Write your mocks against the header-free form, since older code should move off that header.